# Row or backdrop: choosing what a Claude Code mod draws

A mod, which is a Claude Code plugin with code, can draw in several places. Two of them, the transcript row and the backdrop, work on different surfaces.

| | Row | Backdrop |
| :- | :- | :- |
| Where it appears | Terminal transcript, after the latest message | Behind the conversation in the Desktop app's Code tab |
| Call | `$.ui.place` | `$.theme.set` with a `backdrop` |
| Render site | `Placed` | `Backdrop` |
| Minimum Claude Code version | v2.1.314 | v2.1.319 |

**Choose a row** for one line meant for the user in a terminal session, such as a build status. It remains at the spot where it was added while the conversation moves on, and Claude doesn't see it.

**Choose a backdrop** to put something behind the conversation in the Desktop app. The terminal doesn't draw backdrops, so a backdrop is the wrong choice for terminal users. `$.theme.clear()`, also v2.1.319 or later, takes the backdrop off.

A mod can learn from the result of `$.theme.set` whether its backdrop will be drawn. The call resolves with `isDrawn: true` when an app connected to the session says that it draws backdrops. If none does, `isDrawn` is `false` and `reason` gives the cause.

Weigh the effect on other mods before picking a backdrop. A session has a single theme. Calling `$.theme.set` replaces the session's backdrop, colors, message style, and sound, and `$.theme.clear()` removes all of them, no matter which mod set them. For that reason a mod calls `$.theme.clear()` only when the user asks.